# Deleting and cancelling Zoom meetings

In the meeting-lifecycle example of the partner-built Zoom plugin (rest-api skill, anthropics/knowledge-work-plugins), removing a meeting takes one HTTP call: a DELETE to `https://api.zoom.us/v2/meetings/{meetingId}` with a Bearer token. The example notes that success comes back as 204 No Content, so its function reports success by comparing the status code.

```javascript
async function deleteMeeting(accessToken, meetingId, options = {}) {
  const params = new URLSearchParams();

  if (options.occurrenceId) {
    params.append('occurrence_id', options.occurrenceId);
  }

  if (options.scheduleForReminder !== undefined) {
    params.append('schedule_for_reminder', options.scheduleForReminder);
  }

  const url = `https://api.zoom.us/v2/meetings/${meetingId}${params.toString() ? '?' + params.toString() : ''}`;

  const response = await fetch(url, {
    method: 'DELETE',
    headers: {
      'Authorization': `Bearer ${accessToken}`
    }
  });

  if (!response.ok) {
    const error = await response.json();
    throw new Error(`Failed to delete meeting: ${error.message}`);
  }

  return response.status === 204;
}
```

Two optional query parameters adjust the request. With `occurrence_id`, the call cancels a single occurrence of a recurring meeting. With `schedule_for_reminder`, it sends a cancellation email. When neither option is set, the URL has no query string.

Failure follows the pattern also used by the plugin's listing function: test `response.ok`, parse the JSON error body, and throw an Error that embeds `error.message`.

The plugin's `MeetingManager` class, which is constructed with an access token and also offers `createScheduledMeeting`, `updateMeetingTime` and `getUpcomingMeetings`, wraps deletion in a `cancelMeeting` method:

```javascript
async cancelMeeting(meetingId) {
  await this.deleteMeeting(meetingId, {
    schedule_for_reminder: true  // Send cancellation email
  });
  console.log(`Cancelled meeting ${meetingId}`);
}
```

The option is meant to send the cancellation email. Its key differs from the one the standalone function reads: `cancelMeeting` passes `schedule_for_reminder`, while `deleteMeeting` above checks `options.scheduleForReminder`. The class's own `deleteMeeting` helper is left as a placeholder in the example.